# Four terms to learn before your first Message Batch

The Message Batches API takes many Messages requests at once and processes them asynchronously. Four terms come up whenever you build on it.

**`custom_id`.** This is the label that you attach to each request in a batch. Results are not guaranteed to arrive in the order you submitted them, so the label is how an output finds its way back to its input. No two requests in one batch may share a value. A label with meaning, such as `recipe-0417-summary`, makes the matching easy.

**`result`.** Each retrieved item has this field, and it reports one of four outcomes for the request: `succeeded`, `errored`, `canceled`, or `expired`. An `errored` item carries additional information about the error.

**`created_at`.** This timestamp records when the batch was created, and the download period is counted from it. Results can be downloaded for 29 days after `created_at`. The `ended_at` timestamp plays no part in that count, so a batch that ended late has fewer remaining days than its finish time suggests. If a batch behaves unexpectedly, check its age against `created_at` and confirm that nobody canceled it.

**Extended output.** This beta feature lets one request produce up to 300,000 output tokens. It suits tasks that need a very long single-turn response: book-length drafts, technical documentation, exhaustive data extraction, large code scaffolds, and long reasoning chains. Two conditions restrict it. It works only on the Message Batches API, and the model must have a batches ceiling in the output limits table.